With `thinking.display: "updates"`, a Claude Messages API response has text in its progress updates and none in its reasoning blocks. Progress updates are the short notes that supported models, such as `claude-sonnet-5-5`, write between tool calls, so the setting yields a status line for each step of an agent and keeps reasoning off the screen. It is in beta and needs `thinking-display-updates-2026-08-18` on each request. An app that wants the reasoning visible as well should show a summary of the thinking instead.